# Worked example: reading a `scroll` tool use block in the Claude Messages API

A browser tool call in the Claude Messages API is represented by a tool use block. This example takes apart a `BrowserScrollToolUseBlock`. The `id` and coordinates are illustrative, and the block's `caller` field is omitted from the snippet.

```json
{
  "type": "tool_use",
  "id": "example_call-1",
  "name": "scroll",
  "toolset_name": "browser",
  "input": {
    "scroll_direction": "down",
    "target": { "type": "coordinate", "x": 640, "y": 360 },
    "scroll_amount": 5
  }
}
```

**The envelope.** `type` is `"tool_use"` and `toolset_name` is `"browser"`. The `name` field says which tool is called, here `"scroll"`. The `id` must match `^[a-zA-Z0-9_-]+$`, which admits letters, digits, underscores and hyphens. A full block also has a `caller` of type `ToolUseCaller`, which tells which party invoked the call: the model directly, or a server tool on its behalf.

**The input.** Its shape depends on the tool, and for `scroll` it is a `BrowserScrollInput`. The tool scrolls at a viewport position, so `target` has to be a `BrowserCoordinateTarget`. The direction is `"down"`, one of four allowed values along with `"up"`, `"left"` and `"right"`.

**The distance.** `scroll_amount` counts scroll-wheel notches, so this call asks for five. The field is optional, and without it the default of 3 would apply. Valid values run from 1 to 10.

**The wider family.** Browser tool use blocks are gathered under `BrowserToolUseBlock`, a union of 31 types. Among its members are `BrowserNavigateToolUseBlock` and the blocks for `list_tabs`, `new_tab`, `switch_tab`, `close_tab`, `read_page`, `get_page_text`, `read_console` and `read_network`.